**The Zoom plugin's iOS Meeting SDK skill is flagged as not user-invocable, right?**

Right. In the partner-built Zoom plugin for Claude (anthropics/knowledge-work-plugins repository), the header of the `SKILL.md` for `zoom-meeting-sdk-ios` sets `user-invocable: false`. Directly below that setting, it lists seven trigger phrases:

```yaml
user-invocable: false
triggers:
  - "meeting sdk ios"
  - "zoom ios sdk"
  - "mobilertc ios"
  - "ios default ui"
  - "ios custom ui"
  - "join meeting ios"
  - "start meeting ios"
```

All seven contain "ios". Two concern the interface choice ("ios default ui" and "ios custom ui"), and two concern entering a meeting ("join meeting ios" and "start meeting ios"). The plugin's README separately lists explicit slash workflows, among them `/start`, `/build-zoom-meeting-app` and `/debug-zoom`.